**The google-merchant-center-promotions-shipping skill**

google-merchant-center-promotions-shipping is a skill in the Google Merchant Center by Markifact plugin for Claude. It manages three things in Google Merchant Center through Markifact: promotions, shipping and returns. The plugin's listing says to use it for promotion setup and checks, for shipping rates and delivery times, and for return policies and regions.